Claude Mythos Preview supports the effort parameter on the Claude API, in both the Messages API and Managed Agents. Effort controls how many tokens the model spends when it responds. The model does not appear in the effort model lists of the other platforms: Amazon Bedrock, Amazon Bedrock (bedrock-runtime), Claude Platform on AWS, Claude Models on Google Cloud (Anthropic managed or Google managed) and Microsoft Foundry (hosted on Anthropic or on Azure).